**Decision guide: which Claude Enterprise control fits the task**

On November 5, 2026, Anthropic added a security center, generally available inference hooks, centralized management, and further access controls to Claude Enterprise. The Help Center lists some exceptions to availability during beta. The security center shows how Claude is set up, and centralized management provides one console for company-wide settings. The choices below cover policies and access.

**To apply existing data policies to Claude, use inference hooks.** Hooks connect Claude to the data security tools that an organization already uses and work with security vendors. Data loss prevention (DLP) and security policies that the team has already written can then apply to prompts and tool calls. Admins manage hooks in Organization settings.

**To end a member's sessions while keeping the membership, use the Admin API sign-out.** A single call signs the member out on every browser and device, and apps like Claude Code have to sign in again. The call leaves API keys, cloud sessions already running, and scheduled routines in place, and nothing about it stops the member from signing in again. It was in beta at the announcement.

**To help prevent shadow IT, block outside accounts.** Admins can block personal and other outside Claude accounts in Claude Desktop on managed computers.

**To change Claude Desktop behavior without a device management push, use Organization settings.** Admins can set the most-used Claude Desktop settings with no push, and Owners manage those settings in Organization settings, in beta as of November 5, 2026. Owners can also limit which workspace folders people can use with Claude.